Archiving a workspace through `/v1/organizations/workspaces` is possible on both cloud platforms, as are create, get, list and update. So are telemetry destination calls and the beta endpoints `/v1/organizations/analytics/cost` and `/v1/organizations/analytics/usage`. Such requests carry the platform's own credentials rather than the standard ones and target the platform's base URL, which on Google Cloud is the organization-level one. This is how the Admin API is called on Claude Platform on AWS and Claude Models on Google Cloud (Anthropic managed).